**Questions about passkeys and Claude's saved logins**

Saved logins let Claude sign in to websites for you in its browser. They are in beta, with a gradual rollout on Pro, Max, and Ultra plans in the US. A passkey is confirmed with your face, fingerprint, screen lock, or phone.

*What does the passkey protect?*
In "Ask every time" mode, where you approve each sign-in, the passkey unlocks a key that Anthropic doesn't hold. That key encrypts the password with AES-256-GCM as a second lock, on top of the per-login key Anthropic holds for every saved password. An "Always allow" login, which Claude can use without asking, is encrypted with a key Anthropic holds.

*Where do I change a login's mode?*
Open Settings > Capabilities > Saved logins and select the login. The same screen offers "Update password" and "Remove."

*Is the passkey needed to switch modes?*
Yes. Switching requires it, and you may also be asked to enter the password again.

*I switched back to "Ask every time." Is the second lock in place right away?*
Not until you finish the step that locks the login with your passkey. If you leave that step incomplete, Anthropic still holds the key that decrypts the password.

*Can passkey support explain why I'm never offered a save option?*
It can. Some browsers and older apps can't use passkeys for saved logins, so try updating or use Claude on the web. The other possible causes are that the site can't be saved or that the feature hasn't reached your account yet.